Tracing an application's Claude traffic doesn't have to mean editing the application. An organization can tell the Claude API where its observability platform's OTLP endpoint is and how to authenticate, a configuration called a *destination*. The platform then receives spans, one per model request and one per tool use that the API runs, covering Messages API requests and Managed Agents sessions. Delivered data sits with the chosen service, outside Anthropic, under that service's retention and access controls. This capability is Claude Platform's OpenTelemetry support.